The Fulfil connector, listed in the Claude marketplace on claude.com, links Claude to Fulfil, the ERP (enterprise resource planning system) for growing e-commerce brands. On how the connection is addressed, the listing says: "Each merchant connects to their own Fulfil subdomain." The subdomain used is therefore specific to the merchant making the connection.